After a half-finished switch of accounting software, a plumbing company has its books in both QuickBooks and Xero, and the office manager has connected both. She wants a three-month view of the company's cash and is unsure which set of numbers will be used.

The cash-flow-snapshot skill in Anthropic's Small Business plugin does not pick for her. It treats the five ledgers it supports, MYOB, NetSuite, QuickBooks, Xero and Zoho Books, as peers. When two ledgers are connected, the skill tells Claude to ask which one is the source of record and to take totals from that one only. If she answers Xero, Claude takes its totals from Xero alone. The ledger is where the skill looks for accounts receivable aging, accounts payable, fixed costs and the cash balance.